**I've worked in other open source foundations. Was the MCP group charter template written from scratch, or modeled on an existing project?**

It was modeled on Kubernetes. The charter template in SEP-2149 (created 2025-01-15, Final status) was adapted from Kubernetes governance structures and then tailored to the specific needs of the Model Context Protocol (MCP), which were identified through community interviews. A charter is the document in which a Working Group or Interest Group records its mission, scope, leadership and work.

The interviews and community feedback surfaced problems such as unclear authority, inconsistent decision-making, confusion about participation, scope creep and missing escalation paths. One response in the template is the authority table, where each Working Group lists which decisions it can make at which authority level.